# Briefing: Claude Code managed settings through the Organization API

**Scope.** The Claude API's beta Organization endpoints handle an organization's Claude Code managed settings at three levels: an organization-wide configuration, settings for each RBAC (role-based access control) Group, and a default. All of the routes begin with `/v1/organizations/claude_code/managed_settings`.

**Configuration.** The configuration holds two things, the managed settings mode and the RBAC Group order. `GET /v1/organizations/claude_code/managed_settings/configuration` retrieves them. A `POST` to that path changes the mode, the order, or both, and it does so in one atomic write.

**Groups.** To find which RBAC Groups have managed settings, call `GET /v1/organizations/claude_code/managed_settings/rbac_groups`; the group with the highest precedence is listed first. One group's settings live at a path that accepts three methods:

```
GET    /v1/organizations/claude_code/managed_settings/rbac_groups/{rbac_group_id}
POST   /v1/organizations/claude_code/managed_settings/rbac_groups/{rbac_group_id}
DELETE /v1/organizations/claude_code/managed_settings/rbac_groups/{rbac_group_id}
```

`GET` retrieves the group's settings, and `POST` creates them or replaces them. `DELETE` has two effects: the settings are deleted, and the group is taken out of `rbac_group_order`.

**Default.** In `rbac_groups` mode, a member who belongs to no RBAC Group in `rbac_group_order` receives the default managed settings. They are read with `GET /v1/organizations/claude_code/managed_settings/rbac_group_default`. A `POST` to the same path sets or replaces the default, or clears it with `null`.

**How the parts meet.** Because deleting a group's settings also drops that group from `rbac_group_order`, a member whose only group in the order was the deleted one falls under the default in `rbac_groups` mode.